**Troubleshooting: errors and ended subscriptions in the MCP Events Extension**

These entries describe SEP-3415 (Events Extension, created 2026-10-05, Final) as accepted. The current MCP specification takes precedence.

**`events/list` returns `-32601`.** Method not found is how a server that does not offer the extension answers any `events/*` request. Check the protocol revision as well, because the extension has no definition under `2025-11-25` or earlier.

**A client looks for a top-level `events` capability and finds none.** That key came from prototypes of the earlier design sketch and does not belong to the extension. Code written against the sketch moves to the `extensions` entry, and it must also account for different error code numbers and the `resultType` field that revision `2026-07-28` requires on results.

**Subscribing fails with `Forbidden`.** The server checked permission at subscribe time, and the principal may not subscribe to that event type with those arguments.

**A `terminated` signal arrives on a working subscription.** One cause is lost access. Servers re-verify permission periodically at delivery time and end the subscription when, for example, the user is removed from a Slack channel.

**Subscribing fails with `ResourceExhausted`.** A server limit was reached. These limits defend against subscription flooding.

**Webhook deliveries stopped after a while.** A webhook subscription expires at the TTL the server granted unless the client refreshes it. Servers that grant long or no-expiry TTLs explicitly accept the retention burden.

**`deliveryStatus.lastError` says too little.** The field is a fixed category string by design. It never carries raw endpoint bodies, headers or status lines, which keeps it from serving as a probe of internal services.